**Where a tunnel's existing CA lives between setup runs**

A certificate authority (CA) already on a Claude Enterprise MCP tunnel survives a setup rerun as long as setup can still find it. Docker Compose setup writes its CA, together with the proxy's server certificate, to one directory and retains a CA found there: `data/`. Helm and Argo CD installs hold theirs in a Kubernetes Secret named `mcp-tunnel`, or after the install's name if it differs. Leave both in place when retrying. Research preview tunnels need at least release 3.0.0.